# Runbook Review: A Draft Sign-In Checklist for Claude for Government

A tenant administrator drafted these notes on using the **Readiness** page in the Claude for Government tenant admin portal. Each line is followed by the reviewer's comment.

> "Fix the blocked step at the top and ignore the rest."

Change this. The first unfinished required step shows why it is blocked, and it either has a button to the page with the fix or names who it is waiting on, such as **Waiting on Anthropic**. Other unfinished steps sit under **Also review** with their reasons, and they should be checked too if people can't use Claude.

> "Before a domain is verified, Primary Owners and tenant admins can sign in."

This mixes up two checks. Under **Register a domain**, only tenant administrators can sign in, by emailed link, until at least one domain is verified under **Domains**. Primary Owners belong to the single sign-on condition: until single sign-on is connected, only Primary Owners and tenant administrators can sign in, also by emailed link.

> "Find the Connect single sign-on check on the Readiness page."

Readers won't find it there. **Connect single sign-on** shows only on the setup wizard's Finish step. Point them to **Single sign-on**, where the connection is made.

> "For the email attribute check, contact Anthropic."

The tenant administrator owns this one. **Fix the identity provider's email attribute** appears unfinished when sign-in attempts were refused because the identity provider sent no email address. Name both places for the fix: the identity provider's sign-in configuration, or **Attribute mapping**.